The address of the console, the webpage built into a self-hosted Claude Managed Agents server, needs no separate lookup, because it is the one your applications already send API calls to. For a server reached at `https://cma.example.com`, enter `https://cma.example.com/` in a browser. An administrator who has just finished configuring sign-in can verify the result the same way, by opening that page and signing in.